The per-case eval auditor prompt, which asks a model to review one eval case at a time, checks seven flags:

- `ambiguous`: two careful experts could reasonably disagree on the answer.
- `gold_suspect`: the reference answer looks wrong, incomplete or arguable.
- `answerable_from_memory`: a well-read model could answer without doing the intended work.
- `grader_too_strict`: clearly correct answers would be rejected.
- `grader_too_lenient`: clearly wrong answers would be accepted.
- `trivially_cheatable`: a shortcut satisfies the grader without solving the task.
- `other`: anything else that makes the case's result misleading.